Marcus manages developer tooling for a game studio and wants only the engineering group to sign in to the Claude apps gateway. After he restricts access, the graphics programmers are locked out, although their `Graphics` group sits inside `Engineering` in the company directory.

The setting involved is the optional `allowed_groups` field in the `oidc` block of `gateway.yaml`. It limits sign-in to members of the listed identity provider (IdP) groups and works only if the IdP emits groups. Matching is exact and case-sensitive, so `engineering` does not match `Engineering`.

Members of a nested group need one of two fixes. Marcus can configure the IdP to emit flattened membership, or he can list the nested group itself:

```yaml
oidc:
  allowed_groups: [Engineering, Graphics]
```

The gateway reads `gateway.yaml` once, at startup, so he restarts it after the edit.